Trace links and `change.md` excerpts are how a custom hillclimb results page backs up its figures. On this page, built beyond `report.html` for the round-by-round improvement of a Claude app against an eval, every number should lead to its evidence by link. A cell points to its trace file wherever such a file exists. Each round displays the first line of its `change.md`, the file describing that round's change, along with the round's diff.